**My wrapper always sends `initial_events`, sometimes as `[]`. Will the empty case start the agent, or error out? This is Claude Managed Agents.**

Neither. An empty `initial_events` list is equivalent to leaving the field out, so the session is created and then needs a user event from you before work begins.

The non-empty case behaves differently. In Claude Managed Agents (beta), `initial_events` is the optional array of events delivered when a session is created. With at least one event in it, the agent loop starts within the same create call, and the session is created directly in the `running` status without any further request. Your wrapper therefore only needs a follow-up send step to start work when the list is empty.